# Decision guide: should Claude Tag reply on its own or only when mentioned?

Claude Tag, Claude added to a team channel as @Claude, can either respond to posts unprompted or wait to be tagged. An IT help channel team chooses between the two.

**Choose proactive replies when every request should get a first response.** Most requests in an internal help channel begin by needing a policy answer or a question about a detail the requester omitted. Claude can provide either one from the IT knowledge base connected to the channel. With proactive replies on, it does so in the thread of each new request, and the requester does not have to tag it.

**Choose mention-only when people should call on Claude deliberately.** Whether Claude answers untagged messages is governed by the channel's Respond automatically setting. Turning it off takes only a request to Claude, and anyone in the channel can make that request. Requesters then need to write @Claude in their posts.

| Question | Replying on its own | Mention-only |
|---|---|---|
| Respond automatically | On | Off |
| What the requester does | Posts the request | Posts the request with @Claude |

**Choose a weekly summary when the need is an overview.** If the goal is to see what came in over the week, ask Claude for a routine, a job it runs at a set time. Claude can post a summary of the week's requests, and the summary includes posts that did not tag it. Add your time zone when you give the time, for example "Fridays at 4 pm Eastern Time."